**Having the system prompt cached before the first user arrives**

A latency-sensitive application built on the Claude Messages API can arrange for its first real request to read the system prompt from the prompt cache instead of missing it. To get this, send a request carrying the shared system prompt at application startup or on a schedule, wait for it to finish, and only then send user traffic. This technique is called cache pre-warming, and the warming call sets `max_tokens: 0` so that it generates no output.